The `client-letter` skill, part of the legal-clinic plugin in Anthropic's anthropics/claude-for-legal repository, takes one argument that names the type of routine letter. Its argument hint is `[appointment | doc-request | update]`, so the three choices are `appointment`, `doc-request` and `update`. Two example invocations:

```
/legal-clinic:client-letter appointment
```

```
/legal-clinic:client-letter doc-request
```